Elena began debugging a build script with Claude in VS Code's chat panel. Midway, she recalls a tutorial that ran shell commands by starting a line with `!`, and she wants to do the same without losing the conversation.

The `!` shell shortcut, along with some commands, is available only in the Claude Code CLI, the command-line interface you run in a terminal. To use those, Elena runs the CLI in VS Code's terminal, which needs the standalone CLI installed.

Her work carries over, because the Claude Code VS Code extension and the CLI share conversation history and Claude Code settings. A task started in one can continue in the other. In the folder where she started the conversation, she runs this command and selects the conversation:

```bash
claude --resume
```